**What would I actually type to Claude once the Popcorn phone plugin is connected? Some real examples would help.**

Popcorn's Claude marketplace listing offers four prompts to try:

- "Call Sky Tours in Rio and ask in Portuguese if we can move our booking to Tuesday."
- "Call the camera shop in Tokyo when it opens and ask if they have the lens in stock."
- "Call these three restaurants and see who has a table for six on Friday."
- "Who called while I was on my flight, and what did they need?"

The first shows a call to a business abroad in another language, and the second times a call to a foreign shop's opening. The third covers several calls in one request, while the last reviews calls you received.